Before a Claude Managed Agents session can mount a local file such as `data.csv`, the developer needs a file ID for it, and uploading the file produces one. In Ruby, wrap the path in `Pathname(...)`, which calls for `require "pathname"`, and hand it over under the `file:` keyword. Keep the `id` of the object that comes back for the mount step. The Ruby SDK method that performs this upload is `client.beta.files.upload`.

```ruby
require "pathname"

uploaded = client.beta.files.upload(file: Pathname("data.csv"))
file_id = uploaded.id
```